The settings a Claude Tag Slack channel stores are not always the settings that apply in it, because settings levels above the channel also count. By default, `anthropic_beta_claude_tag_slack_channels` in the Anthropic Terraform provider reports only the stored values in `settings`. To see what is in effect, along with a `sources` object in which each member names the originating level, set the Boolean argument `include_inherited` to `true`. An explicit `false` behaves the same as omitting it.

```hcl
data "anthropic_beta_claude_tag_slack_channels" "effective" {
  slack_workspace_id = "T0123ABCD"
  slack_channel_id   = "C0456EFGH"
  include_inherited  = true
}
```